# Worked Example: Reading the `agent` Object of a Managed Agents Session

A developer calls the Claude API's beta Get Session endpoint (`GET /v1/sessions/{session_id}`) and wants to know how the session's agent is configured. The session embeds that configuration in its `agent` field. Here is the example object, with the `description` and `system` strings omitted for length:

```json
{
  "id": "agent_011CZkYpogX7uDKUyvBTophP",
  "execution_identity": {"type": "service_account"},
  "mcp_servers": [
    {"name": "example-mcp", "type": "url",
     "url": "https://example-server.modelcontextprotocol.io/sse"}
  ],
  "model": {"id": "claude-opus-5-5", "effort": {"type": "low"},
            "inference_geo": "inference_geo", "speed": "standard"},
  "multiagent": null,
  "name": "My First Agent",
  "skills": [
    {"skill_id": "xlsx", "type": "anthropic", "version": "1"},
    {"skill_id": "skill_011CZkZFNu9hAbo3jZPRgTmx", "type": "custom", "version": "2"}
  ],
  "tools": [
    {"configs": [],
     "default_config": {"enabled": true,
                        "permission_policy": {"type": "always_ask"}},
     "type": "agent_toolset_20260401"}
  ],
  "type": "agent",
  "version": 1
}
```

**Identity.** The agent is called "My First Agent", its `id` starts with `agent_`, its `type` is `agent`, and its `version` is the number 1. It has an `execution_identity` of type `service_account`, and `multiagent` is `null`.

**Model.** The `model` value is an object, not a plain string. The model ID `claude-opus-5-5` sits at `model.id`, next to `effort`, `inference_geo` and `speed`. Note that `effort` is itself an object, so the value `low` is at `model.effort.type`.

**MCP servers.** One server is listed, described by a `name`, the type `url` and its `url`.

**Skills.** Each entry has `skill_id`, `type` and `version`. The Anthropic skill uses the short ID `xlsx`; the custom one uses a `skill_...` ID. Skill versions are strings here, unlike the agent's numeric version.

**Tools.** The single toolset has type `agent_toolset_20260401` and an empty `configs` array. Its `default_config` sets `enabled` to `true` and the permission policy to `always_ask`.